**Quick reference: create, continue or no thread for async tool conversations**

Each turn of a Claude Messages API conversation can go out in one of three shapes. With message threads (beta, header `message-threads-2026-08-12`), a *create* request (`"thread": {"type": "create"}`) sends the full conversation, and a *continue* request (`"thread": {"type": "continue", ...}`) sends only what is new. A request *without `thread`* sends everything and uses no thread. When async tools are involved, meaning calls that keep running and report afterward through late results, the situation decides the shape.

| Situation | Request to send |
|---|---|
| The async tools wait tool must be declared | Create. Continue requests cannot carry `tools`. |
| A continue request with a result returned 404 `thread_not_found` | Create, replaying your own copy with the result included. |
| The last `user` message must change after a response that you leave out | Create, from an edited copy. Later requests cannot modify earlier messages. |
| Most late results would arrive after the thread expires | Without `thread`. |
| A call is running at a `compaction` block | Without `thread`, keeping the `compact_20260112` edit. |

The second row works because create requests are as permissive as unthreaded ones: any result accepted without `thread` is accepted on create.

The last row concerns threads that send `compact_20260112` in the single form of threshold compaction permitted on a thread. Send the full conversation, with the messages from before the block retained and the block placed after them. Stay unthreaded until a later `compaction` block both has a summary and has no call running at it. That block alone then begins the next thread.